**Our Claude Code gateway prints a boxed message about the public internet every single time it boots. What triggers it?**

The trigger is an empty `access_control.allow_cidrs` setting. The gateway already showed a start-up warning in that state. Claude Code 2.1.329 (November 19, 2026) changed that warning to a notice that appears at every start and is drawn in a box in text logs. Its message is that you must never expose the gateway to the public internet.

Seeing it on each boot is the intended behavior while `access_control.allow_cidrs` stays empty. Treat it as a prompt to confirm that your gateway is not reachable from the public internet.